The AI-native SDLC playbook is an Anthropic article on Claude.com that gives a blueprint for an enterprise software development lifecycle (SDLC) in which every stage is fully enabled by AI. It names six stages: plan, design, build, test, deploy and maintain. The goal is that acceleration at one stage isn't bottlenecked by another. The playbook drew on Anthropic's own experience and its work with large, regulated enterprises, and governance and auditability were essential components of each step. A follow-up article dated December 17, 2026 called it the most popular article on Claude.com.